**Q: For TikTok-style captions with QuickDesign, I figured I'd just tell the video model in the prompt to put the words on screen. Isn't that how it's done?**

Not in the QuickDesign CLI skill. Its prompt skeleton tells the video model "No subtitles or on-screen text.", and captions are added after generation with `quickdesign video subtitle`. Those captions come from real automatic speech recognition (ASR) rather than being burned in by the video model. The quick-start example produces karaoke-style captions using `--style tiktok` and `--language en`, writing a new file. Details are in `references/auto-subtitle.md`.

```bash
quickdesign video subtitle ./final.mp4 \
  --style tiktok --language en \
  -o ./final-subbed.mp4 --wait
```